**Which builder and imports do I need to report "tests passed" from my own test-runner tool to a Claude Managed Agents session? Java SDK.**

You need `BetaManagedAgentsUserCustomToolResultEventParams` wrapped in `EventSendParams`, both from `com.anthropic.models.beta.sessions.events`. The result travels as an event sent to the session:

```java
import com.anthropic.models.beta.sessions.events.BetaManagedAgentsUserCustomToolResultEventParams;
import com.anthropic.models.beta.sessions.events.EventSendParams;

client.beta().sessions().events().send(session.id(), EventSendParams.builder()
    .addEvent(BetaManagedAgentsUserCustomToolResultEventParams.builder()
        .customToolUseId("sevt_abc123")
        .addTextContent("All 42 tests passed.")
        .build())
    .build());
```

Replace `sevt_abc123` with the id of the `agent.custom_tool_use` event that requested the run, and pass your output to `addTextContent`. Send this only after looking at that event's `evaluated_permission`: an `ask` must be confirmed before the tool runs, and a `deny` is never run or answered.